**Is the 300k-token batch output beta an Opus-only perk? I'd like to try it on something smaller.**

It reaches beyond Opus. On the Message Batches API, the `output-300k-2026-03-24` beta header allows up to 300k output tokens on these nine models:

- Opus: Claude Opus 5.5, Claude Opus 5, Claude Opus 4.8, Claude Opus 4.7, Claude Opus 4.6
- Sonnet: Claude Sonnet 5.5, Claude Sonnet 5, Claude Sonnet 4.6
- Haiku: Claude Haiku 5.5

Check the exact version before you rely on it, since Claude Opus 5.6, Claude Sonnet 5.6, and Claude Fable 5.2 are not on this list. The higher limit applies to batch requests only. The synchronous Messages API has its own max output, which is 128K tokens on Claude Opus 4.6 and Claude Haiku 5.5.